**Wildcards in Claude Approvals `paths`**

`*` in a rule's `paths` pattern matches any characters within one folder. `**` matches any number of folders, dot folders included, and has to be a whole segment, as in `**/*.go`. `{a,b}` matches alternatives, `[ab]` matches one character of a set, and `?` matches any one character. For every file in a folder, the form is `infra/**`. A bare `infra` matches no file in that folder, and Claude Approvals refuses `infra/`. The patterns go in `.claude/approvals.yml`, inside double quotes.

```yaml
    paths: ["**/*.go", "infra/**"]
```